**Apify plugin for Claude: which tools have the `apify--` prefix?**

Four tools in the Apify plugin's Claude marketplace listing start with `apify--`, written with two hyphens after the company name:

- `apify--rag-web-browser`
- `apify--screenshot-url`
- `apify--web-fetch`
- `apify--website-content-crawler`

None of the other tools in the Apify listing carry that prefix. They have names such as `search-actors`, `get-dataset` and `abort-actor-run`, which begin with a verb. The four prefixed names refer to a web browser, a URL screenshot, a web fetch and a website content crawler.